Priya runs engineering for a market research startup whose app lets Claude look things up online. She worries that one broad question from an analyst could set off a long chain of lookups, and she wants a firm ceiling.

The `max_uses` field in the schema of Claude's built-in web search tool, part of the Claude API, provides it. The field limits how many searches Claude can perform, which prevents excessive API calls. The limit matters because Claude may run follow-up searches based on what the first results show. It counts searches, and a single search already returns multiple results. This Python schema allows five searches:

```python
web_search_schema = {
    "type": "web_search_20250305",
    "name": "web_search",
    "max_uses": 5
}
```

The organization must have the Web Search tool enabled at https://platform.claude.com/settings/capabilities to use it.